**I'm new to this and came across Backlog MCP Server in the Claude marketplace. I assumed "Backlog" just meant a generic to-do list. Is that right?**

No, in this case Backlog is the name of a specific product from Nulab. Nulab's Backlog is a platform that combines project management, issue tracking and Git/SVN, meaning the Git and SVN version-control systems. According to the Backlog MCP Server listing in the Claude marketplace, the platform is used by teams worldwide. Backlog MCP Server is the plugin that connects Claude to that platform, so that its projects, issues, comments, wikis and version-control activity can be managed from a conversation with Claude.